**Showing Claude real rows as well as the schema**

A schema lists tables, columns and types, but not what the stored values look like. A few actual rows from every relevant table add that content and can lead Claude to better SQL when it converts natural-language questions. One layout puts column names on the first line and pipe-separated values below:

```
id | name | age | department_id | salary | hire_date
1 | John Doe | 35 | 2 | 75000.0 | 2020-01-15
```

"Text to SQL with Claude," published in the Claude Cookbook on September 23, 2024, calls these data samples and wraps its example in `<data_sample>` tags.